**I'm partway through allowing browser sign-in instead of the Entra broker for Claude Code. The final step says "Turn on both switches". Should I just do it now?**

That depends on whether sign-in from Claude Code is already turned on in the Enterprise Admin Console. If it isn't on yet, complete the other steps now and hold back **Turn on both switches** until you turn on sign-in from Claude Code. If it is already on, tell developers first, then take that last step.

The change matters to them: where Claude Code 2.1.345 or later signs developers in with in-app Workforce Identity or Entra ID sign-in, it refuses each prompt until the developer runs `/login`, and their own cloud credentials don't sign model requests.